`/mnt/session/outputs/` is the directory whose contents a client can retrieve from a Claude Managed Agents session (beta). What the agent writes there is what gets saved when the client lists the files scoped to the session and downloads them. In the C# SDK, the listing is `client.Beta.Files.List` with `ScopeID = session.ID` and `Betas = ["managed-agents-2026-04-01"]`, and each downloadable file is fetched with `client.Files.Download(file.ID)`.